Sending events to a Claude Managed Agents session on Amazon Bedrock never blocks on the sandbox, right? I've been treating it as fire-and-forget everywhere.

That's not true for every session. If the session has no S3 resource and no S3 skills folder, the Send Events request (`POST /anthropic/v1/sessions/{session_id}/events`) can wait for the sandbox, and it can fail if the sandbox does not start. Your code should be ready for both the wait and the failure in those sessions.

The behavior you describe belongs to sessions with an `s3_mount` or `s3_object` resource. There, the request does not wait for the sandbox and still succeeds when the sandbox fails to start.